A paralegal at a small law office has two versions of a lease, one sent out last week and one returned by the other side this morning. She wants to see exactly which clauses changed, with the edits marked up, and the returned copy is a PDF.

The Diffchecker plugin, listed in the Claude plugin marketplace, fits this job. Diffchecker makes it, and the listing is marked Anthropic verified. It redlines Word and PDF documents, meaning it marks the differences between two versions. It also compares text, images and spreadsheets, so it would serve her equally if the two files were rent schedules in spreadsheet form.

The work is done on her own computer with Diffchecker Desktop, so she uses the plugin together with that desktop application.